Farah runs operations for an events agency and switches between Cowork and Claude Code cloud sessions. After turning on a budgeting plugin for her claude.ai account, she looks for an install step in each place and wants to know when the plugin will actually arrive.

Plugins turned on for a claude.ai account are synced, loading as `<name>@synced`, and the download is tied to the start of the work. In Cowork, Claude Code downloads them into the session's own environment when the session starts. In cloud sessions, they download when Farah starts a session or when Claude starts a thread in her project. A self-hosted environment on Amazon Bedrock or Google Cloud's Agent Platform has its own differences.

If she toggles a plugin during a Cowork session that runs in the cloud, she keeps working there, and starts a new session if nothing has changed after a few messages.